**An MCP server opened a file that Claude Code policy denies**

A script or an MCP server opening `./.env` is possible even when the Claude Code policy contains `Read(./.env)` as a deny rule: if `Read` rules are the only control, such programs retain access to the denied files. An administrator who wants to decide which MCP servers developers are able to run needs a separate control, the managed MCP allowlist, alongside those deny rules.